Whenever its meal-planning agent is silent for a while, a fitness app assumes a crash and starts over. Sometimes the agent was still working, and sometimes it was waiting for the user's reply.

Claude Managed Agents (beta, header `managed-agents-2026-04-01`) reports the state directly, so the timer can go:

| Event | Meaning |
| --- | --- |
| `session.status_running` | The agent is actively processing. |
| `session.status_idle` | The task is finished and the agent waits for input. `stop_reason` says why it stopped. |
| `session.status_rescheduled` | A transient error occurred and the session is retrying automatically. |
| `session.status_terminated` | The session ended through an unrecoverable error or by being archived. |

A rescheduled session needs no restart from the app. For detail about a failure during processing, `session.error` includes a typed `error` object with a `retry_status`.